Forty minutes into a Claude Code session, a game programmer facing a deadline thinks about flipping a speed setting on for the remaining work. He wants to know whether the timing of that switch affects what he pays.

It does. Fast mode is part of the key for Claude Code's prompt cache, the stored state that lets the unchanged start of a request be reused cheaply. Turning fast mode on mid-conversation makes the conversation get prefilled again, meaning processed anew as input, and that re-prefill happens at fast mode prices.

Lydia Hallie's article of August 14, 2026, "Maximizing the value of your Claude Code sessions", therefore advises that anyone who is going to use fast mode should turn it on at the start of the session. The reverse move carries no such penalty: turning fast mode off again is free as far as the cache is concerned.